**`allowedWorkspaceFolders` on a remote host**

`allowedWorkspaceFolders` is where administrators list the folders that users work in during Claude Desktop SSH remote sessions. If a user picks a directory that falls outside every entry, Claude Desktop refuses to start the session. Entries are interpreted on the host, so `~` stands for the SSH user's home: `~/projects` means the `projects` folder in that home. Entries written with `%VAR%` are ignored on the host.